**Q: Could you lay out every permission involved in a message batch's life, from submitting it to cleaning it up, and who holds each?**

Claude Models on Google Cloud (Anthropic managed) uses five IAM permissions for message batches. Admin, User and Viewer below mean `roles/claude.admin`, `roles/claude.user` and `roles/claude.viewer`.

| Step | Permission | Route | Roles |
| --- | --- | --- | --- |
| Submit | `messageBatches.create` | `POST /v1/messages/batches` | Admin, User |
| List | `messageBatches.list` | `GET /v1/messages/batches` | Admin, User, Viewer |
| Read metadata and results | `messageBatches.get` | `GET /v1/messages/batches/{message_batch_id}` and its `/results` | Admin, User, Viewer |
| Cancel | `messageBatches.cancel` | `POST /v1/messages/batches/{message_batch_id}/cancel` | Admin, User |
| Delete | `messageBatches.delete` | `DELETE /v1/messages/batches/{message_batch_id}` | Admin, User |

A viewer can follow batches and download their results but can't submit, cancel or delete one.